**Q: Claude drafted a launch plan for me at high effort. Now I only need a one-line recap. How would I make that follow-up lighter in Python?**

A routine follow-up like this is a typical case for per-message effort, a beta Claude API feature on select models. Keep the top-level effort at `high`, pass the beta value, and place an empty system message with the lower level between the last `assistant` turn and the new `user` turn.

```python
client = anthropic.Anthropic()

response = client.beta.messages.create(
    model="claude-opus-5-6",
    max_tokens=4096,
    output_config={"effort": "high"},
    messages=[
        {"role": "user", "content": "Plan a product launch in three short steps."},
        {"role": "assistant", "content": "1. Freeze features. 2. Test. 3. Announce."},
        {"role": "system", "content": [], "output_config": {"effort": "low"}},
        {"role": "user", "content": "Summarize the plan in one sentence."},
    ],
    betas=["mid-conversation-output-config-2026-07-01"],
)
```

Claude Opus 5.6 answers the summary request at `low`.